**`lastSyncId` in Linear mutation responses**

`lastSyncId` is a value that Linear GraphQL mutations return, together with `success` and the affected object. It can be used with Linear's sync APIs for incremental replication. According to the `linear-api` skill in Anthropic's claude-tag-plugins repository, a caller making a one-off call can ignore it. The response of a mutation has this shape:

```
{ success, lastSyncId, <object> }
```